# How to review your task list with the productivity plugin

The task-management skill in the productivity plugin from anthropics/knowledge-work-plugins keeps tasks in a file named `TASKS.md`. These steps show how to check on that list.

**1. Know the layout.** When Claude creates a new `TASKS.md`, the skill requires this exact template, with no sample tasks added:

```markdown
# Tasks

## Active

## Waiting On

## Someday

## Done
```

**2. Ask for an overview.** Say "what's on my plate" or "my tasks". The skill instructs Claude to read the file, give a summary of the Active and Waiting On sections, and point out anything that is overdue or urgent.

**3. Check on pending items.** Ask "what am I waiting on". For this question Claude is told to read the Waiting On section and to state how long each entry has been waiting.

**4. Rearrange on the board.** The plugin's visual dashboard has a task board that reads from and writes to the same `TASKS.md`. You can drag and drop tasks, and also sections, to change their order, and the board saves your changes automatically. If the file is edited via the CLI, the board detects the external change and syncs.

**5. Expect Done to be trimmed.** Completed items are not meant to accumulate. The skill's convention is to keep entries in the Done section for roughly one week and then clear out the old ones.